**Import from another device under `claudeAiImport`**

`claudeAiImport` with `enabled` gained a wider Import in Claude Desktop v4.23118.0 (2026-11-05). Import brought over attached files, projects and their files, memory, scheduled tasks, saved skills, uploaded plugins, some app preferences and local MCP (Model Context Protocol) servers from another device's export. It does this once the user confirms that the export is their own. Tasks, plugins and skills arrive turned off.